**From an OAuth access token to a saved vault credential, inside out**

With an access token for an MCP server in hand, a Java program saves it for Claude Managed Agents (beta) in three steps. The token, server URL, expiry and refresh settings form the auth object. A display name and that auth object form the request. The request is then sent along with the ID of the vault, the container for such credentials. In the Anthropic Java SDK these pieces are `BetaManagedAgentsMcpOAuthCreateParams`, `CredentialCreateParams` and `client.beta().vaults().credentials().create`.

```java
var auth = BetaManagedAgentsMcpOAuthCreateParams.builder()
    .mcpServerUrl("https://mcp.slack.com/mcp")
    .accessToken("xoxp-...")
    .expiresAt(OffsetDateTime.parse("2026-04-15T00:00:00Z"))
    .refresh(refreshParams) // a BetaManagedAgentsMcpOAuthRefreshParams
    .build();

client.beta().vaults().credentials().create(vault.id(),
    CredentialCreateParams.builder().displayName("Alice's Slack").auth(auth).build());
```